An IT coordinator named Devraj wants everyone at his company to enter a texted code when they sign in to Claude. One employee tries to set it up, clicks "Text me a code," and gets a message that the option isn't available to her.

The cause is the company's plan or sign-in setup. Two-step verification by text message, which asks for a six-digit code after sign-in, is available for Claude accounts on the Free, Pro, Max, Ultra, and Team plans. It can't be set up by users who belong to an organization on the Enterprise plan, or whose organization requires single sign-on (SSO) for their email domain. Devraj should check whether either condition applies to his company, because users in those two cases see that message at the "Text me a code" step.